Halfway through the afternoon, a budget analyst on detail from another agency sees the Claude for Government desktop application show this error, although he signed in that morning without trouble:

```text
Your organization restricts which accounts can be used from this network. Contact your IT administrator.
```

This is how a Claude for Government tenant restriction looks to someone who is already signed in. The host agency's proxy has started injecting the `Anthropic-Allowed-Tenant-Ids` header, a list of the tenants permitted on that network, and his tenant is not in it. The restriction takes effect the moment the proxy begins injecting the header, and every request is checked, so an earlier sign-in gives no exemption. The same in-product error appears when an application makes a request in the background. The next step is the one the message names: contact the IT administrator.